**What Acknowledge Work does**

Acknowledge Work, a beta endpoint in the Claude API, records that a work item has been received. A work item is a unit of work in a self-hosted environment. The call has two effects: the item's state changes from `queued` to `starting`, and the item is removed from the queue. Direct invocation is not required, because the pre-built environment worker provided in the SDKs and CLI makes the call automatically.